**Cowork's questions and sidebar plan**

Cowork often does some planning up front. After your first prompt, Claude may ask questions about how to handle the task, for instance how to handle a batch of vendors. It then builds a plan that you can review in the sidebar. Front-loading the questions and the plan helps Claude run the task end-to-end with fewer interruptions.